Transcribing files on demand or processing archives in batch with Zoom's AI Services Scribe is what "Scribe Transcription Pipeline" covers. Live work is split across three other guides: consuming live media and transcript streams through RTMS in "Real-Time Media Streams", running Linux bots for live transcription workloads in "Transcription Bot (Linux)", and building bots that join, capture, and analyze meetings in real time in "Meeting Bots". Each is linked from the use-case index of `zoom-general`, in the Zoom plugin of the anthropics/knowledge-work-plugins GitHub repository.